Four organization-level `aws-external-anthropic` actions belong in a custom IAM policy for Enterprise Frontier Safeguards (beta) setup on Claude Platform on AWS, alongside the storage actions. `GetAccountPrograms` shows what Anthropic has approved for your organization. `GetAccountWorkspacePolicy` shows your organization's policy for new workspaces, and `UpdateAccountWorkspacePolicy` changes it. `UpdateComplianceSettings` changes the Compliance API setting. Allow them on `Resource: "*"`.